# Design note: a session diagnostics mod for Claude Code

**Goal.** The mod writes observations to the transcript with `$.ui.log` and changes no behavior. Every handler ends by returning `next(e)`, which hands the event to the next handler in the chain.

**Transcript location.** We handle the settings hook event `Stop`, which fires when Claude finishes responding, under its prefixed name:

```javascript
on('classic.Stop', async ($, e, next) => {
  $.ui.log('Transcript saved at ' + e.transcript_path)
  return next(e)
})
```

Since the event is passed on, `Stop` hooks defined in settings files keep running and the turn ends as it otherwise would.

**Tool calls.** A `classic.PreToolUse` handler gets a narrower event than other `classic.` handlers, whose `e` mirrors the fields their settings hooks read from stdin. It describes only the call, so we limit ourselves to `e.tool` and built-in tool arguments such as Bash's `e.command`.

**Settings origins.** A `settings.read` hook, which runs when settings are read, lists the sources in `e.layers` (Claude Code v2.1.304 or later; empty in `claude plugin test`). We label `policy` as managed settings, `flag` as settings given with `--settings`, and `plugin` as settings supplied by enabled plugins. We won't request `plugin` through `$.settings.read`, because it names a layer and isn't an accepted `source`.

**Risk: the built-in guard.** On a Team or Enterprise login or a managed machine, the guard skips `classic.` hooks by default in a mod the user installs, and it can skip `settings.read` in a mod that is installed or loaded with `--plugin-dir`. If the debug log shows that the guard skipped the `settings.read` hook, the remedy is to ask the organization's administrator to install the mod as one of the organization's mods.